**Building a read-only agent with the Claude Agent SDK**

For an agent that should study a codebase without modifying it, the Claude Agent SDK tool combination is `Read`, `Glob` and `Grep`. Where you put those names matters. A pre-approval list, `allowedTools` in TypeScript or `allowed_tools` in Python, leaves other tools such as `Edit` and `Bash` callable as far as the permission mode permits, so it does not make the agent read-only. To confine the built-in tools to these three, supply them through the `tools` option.